**Grep or DuckDB: which one reads reference data in the anthropics/healthcare fraud-detection skill?**

It depends on who is reading, because the skill has one storage layer and two read paths. Detectors, `source-row.js` and anything that gets cited read the DuckDB database through `query()` in `duck.js`. That is an exact, indexed lookup that returns one row rather than running a 50 MB grep.

The skill's Discovery and Synthesize agents have a choice. They may grep the raw source files kept on disk, or they may inspect a table directly:

```
duckdb … -c "DESCRIBE t; SELECT * LIMIT 5"
```

The DuckDB command gives the same discoverability with far fewer tokens.